Five million input tokens and one million output tokens cost $20 on Claude Sonnet 5.6 at its base price of $2 input / $10 output per million tokens. The same volume can be processed for $10, because one way of submitting requests takes half off both sides of the bill. That 50% discount comes from sending the requests through the Batch API.